**Q: Tunnel to my local MCP server is up. Where in Claude do I plug it in, and why might requests through it fail?**

Add it as a custom connector:

1. In Claude, go to the Connectors directory at claude.ai/customize/connectors.
2. Select **Add**, then **Add custom connector**.
3. Enter the tunnel's `/mcp` URL, meaning the public HTTPS address from a tool such as `cloudflared` or `ngrok` with the `/mcp` path.

As for failures, check how your app was created. If it comes from the MCP SDK's `createMcpExpressApp()`, you need the `allowedHosts` option before requests through the tunnel succeed. Keep the tunnel running only while you test, since it exposes your local server publicly.